Different parts of a complex problem may call for different handling: one part may need its own prompt, another its own tools, and a third a distinct approach altogether. Requests to Claude that run side by side can vary in all of these ways, each shaped for the purpose it serves. This freedom is the key insight of the parallelization workflow, whose parallel sub-tasks are not required to be copies of one another.